Inspectors on agency-managed laptops try to link their Microsoft accounts to Claude and get the code `AADSTS7000218`. The help desk technician guesses that someone forgot to create a secret for the app.

No secret is missing. With the Microsoft 365 connector in Claude for Government, Claude Desktop signs in as a public client, meaning it has no client secret. The Microsoft Entra app must permit that. When **Allow public client flows** is off, brokered sign-in, which goes through the operating system's account broker, fails on managed devices with that Entra error.

The Entra administrator opens the app's **Authentication** page, sets **Allow public client flows** to **Yes**, and selects **Save**.

The setting has a side effect: it also permits the device-code sign-in flow, which attackers can abuse for phishing. A Conditional Access policy scoped to **All resources** can block that flow, and the connector works either way.